Wind turbine maintenance reports pile up on servers that an energy operator runs itself, and its developer wants an agent to execute there and remember findings between jobs. The company uses Claude Models on Google Cloud (Anthropic managed), the Claude API run by Anthropic and reached through a Google Cloud project.

Claude Managed Agents offers self-hosted sandboxes (beta) on this platform, with two gaps. First, memory stores (beta) aren't supported inside self-hosted sandboxes, so any session that needs a memory store must run in a cloud environment. Second, the pre-built self-hosted workers aren't supported, so the developer implements her own worker, which calls the Environments Work endpoints directly.

She sorts the jobs accordingly. Sessions that depend on memory stores go to a cloud environment, and sessions that must run on the operator's servers use a self-hosted sandbox with her custom worker and no memory store.